# Design Note: Adopting RAG for a Collection of Financial Reports

**Context.** The application answers questions about several very large financial reports using the Claude API. This note records the choice of Retrieval Augmented Generation (RAG), in which documents are cut into chunks and only the chunks most relevant to a question enter the prompt.

**Why RAG suits this case.** RAG is especially valuable for very large documents, for multiple documents, and where cost and performance need optimizing. Its benefits match those needs: it scales to very large documents, it works with more than one document, its smaller prompts are cheaper and faster, and Claude can focus on only the most relevant content.

**What the project gives up.** RAG exchanges simplicity for scalability and efficiency. It brings many technical decisions and more upfront work than putting everything in one prompt, an approach known as prompt stuffing. Developers have to weigh that complexity against the benefits for their own application. In this project the deciding factor is that RAG makes it possible to work with document collections that prompt stuffing could not handle.

**Open decision: chunking method.** Many ways to chunk text exist. The two candidates are equal-sized portions and chunks based on document structure, such as headers and sections. Both involve trade-offs, which will be evaluated against these reports before one is chosen.

**Known risk.** The chunks included in a prompt might not hold all the context that Claude needs for an answer. The chunking evaluation should take this risk into account.